Claude Platform (API) continues to make Claude Haiku 4.5 available. The October 29, 2026 change, in which Anthropic removed Haiku 4.5 from the model selector, concerned chat, Claude Cowork, and Claude Design on the Free, Pro, and Max plans. Haiku 4.5 on Claude Platform was not affected by it.